A hardware store's help kiosk, written in Go, shows the agent's answer building up bit by bit. A staff monitor that opens its own connection to the same session shows no partial text, and neither does the session's stored history.

Both observations match how event deltas work in Claude Managed Agents (beta). These preview events are emitted only on stream connections that opt in, whether the connection is session-level or per-thread. The monitor must therefore opt in itself, with the Go parameter `EventDeltas`. The base name is `event_deltas`; C# also uses `EventDeltas`, Java and PHP use `eventDeltas`, curl uses `event_deltas[]`, and the CLI flag is `--event-delta`.

The history will stay free of previews no matter who opts in, because the server never persists deltas to the session's event history.